**Q: Python setup for Claude Models on Google Cloud (Anthropic managed)? What do I install and import?**

Install the `anthropic` package with its `google_cloud` extra. The `-U` flag upgrades to the latest release, which is the one to use:

```bash
pip install -U "anthropic[google_cloud]"
```

Then import and construct the client:

```python
from anthropic import AnthropicGoogleCloud

client = AnthropicGoogleCloud()
```

`AnthropicGoogleCloud` is the beta Python client for the Anthropic-operated Claude API reached through a Google Cloud project. Don't confuse it with `AnthropicVertex`, which targets Google's separately operated Vertex AI. With no constructor arguments, the client takes settings from environment variables, including `ANTHROPIC_GOOGLE_CLOUD_WORKSPACE_ID`, which is required unless you set a base URL. Once it is built, call `client.messages.create(...)` as you would on `Anthropic()`.